**Why a careful description doesn't fix a mixed MCP tool**

An author whose MCP tool both reads and modifies records might try listing the safe and unsafe operations in its description. Anthropic's connector directory review doesn't accept that. The operations themselves need to be in different tools: one read-only tool, plus at least one tool for writes. The preferred layout goes a step further and gives creating, updating, and deleting a tool each, although that finer split is ideal rather than mandatory. This is the directory's rule on separating read and write tools.